A reliability engineer reviewing a Zoom integration worries about a narrow case: a request picks up a cached credential in its last moments and reaches Zoom after it has lapsed. The Zoom plugin's Server-to-Server OAuth with Redis example, in Anthropic's knowledge-work-plugins repository, handles this in its `setToken` function:

```javascript
const setToken = async (redis, { access_token, expires_in }) => {
  // Cache with TTL (10 second buffer before actual expiration)
  await redis.setex('access_token', expires_in - 10, access_token);
};
```

The three arguments to `setex` are the key name `'access_token'`, the time to live (TTL) and the token itself. The TTL is Zoom's `expires_in` value minus 10, so the Redis key expires 10 seconds before the Zoom token actually does. Once the key is gone, the next request fetches a fresh token. The example lists this 10-second buffer among its benefits and says that it prevents race conditions.